A developer-relations lead named Sofia keeps pasting a chat message telling colleagues who use the company SDK to install its Claude Code plugin. She would prefer the recommendation to appear by itself in projects that depend on the SDK.

A `manifestDeps` relevance signal does that. With this entry in `marketplace.json`, Claude Code suggests the plugin after Claude reads a `package.json` listing the SDK's npm package, shown as `<SDK_PACKAGE>`:

```json
{
  "name": "your-plugin",
  "source": "./plugins/your-plugin",
  "relevance": {
    "signals": {
      "manifestDeps": [
        {
          "file": "[/\\\\]package\\.json$",
          "pattern": "\"<SDK_PACKAGE>\"\\s*:"
        }
      ]
    }
  }
}
```

Both values are JavaScript regular expressions. The class `[/\\\\]` accepts a forward slash or a backslash as the separator, and `\\.` makes the dot literal. JSON requires every regex backslash to be doubled. An administrator must still allowlist the marketplace before terminal users see the suggestion.